**For a trained engineer like Vulcan's CTO, does Claude Code mean handing off tasks and trusting the results?**

Handing off, yes, but with checking. Christopher Minge, CTO of Vulcan Technologies and formerly at Google, described his experience in Anthropic's November 2025 article on YC startups. He said it feels a little like having a co-worker at Google to whom he gives all his ideas and tasks, and who makes mistakes frequently. He defined his own role as "delegating to several Claude Code instances and getting good at checking for common mistakes and communicating ideas effectively." Review is therefore part of the job as he sees it, alongside delegation and clear communication.